**A colleague offered to help debug my failing apply and asked for "the provider log." I use `anthropics/anthropic` and have no idea where that comes from.**

You produce it by turning on debug logging for a run. The environment variable `TF_LOG_PROVIDER`, set to `DEBUG`, makes the Anthropic Terraform provider log every request and response. This command runs the apply and writes the log to a file:

```bash
TF_LOG_PROVIDER=DEBUG terraform apply 2> provider.log
```

Read `provider.log` before you send it. The provider redacts its own credentials and the fields that its schema marks as sensitive, but a secret can still turn up somewhere else, such as in an error message.